Suppose a team wants Terraform to create a `research` workspace on the Claude API and then deploy Managed Agents resources into it. The order of operations in the Anthropic provider gets in the way: authentication happens ahead of planning, and the credential fixes which workspace is used. Split the work across two configurations, one that creates the workspace plus a federation rule for it, and another that uses a credential for that workspace. A single `terraform apply` can't cover both steps.